Someone looking on academy.claude.com for a train-the-trainer course about AI fluency at the pK-12 level will find one made up of four lessons. Claude Academy, the site that hosts it, gives the course the title "AI Fluency for pK-12 Train the Trainer". A person who works through all four lessons has covered the whole course.